If HIPAA eligibility is a requirement for a workload, rubric-graded agent sessions on Claude Platform are ruled out. The feature behind those sessions is outcomes, part of the beta Claude Managed Agents product, which lets an agent revise an artifact until a grader finds that it meets written criteria. Its data handling entry for HIPAA says "Not eligible." Dropping the outcome and running a plain Managed Agents session changes nothing here, because the ineligibility applies to every sub-feature of Managed Agents.